**What's the minimum a Safety Case response file needs? I'd also like to add a `reviewer_notes` field for context.**

Skip the notes field, since any unlisted field makes the file invalid. In Enterprise Frontier Safeguards (beta), the response file reports your findings on a Safety Case, Anthropic's request to investigate messages. Four fields are required:

- `schema_version`: only the number `1` is accepted
- `case_id`: the Safety Case's `id`
- `submitted_at`: an ISO 8601 time with an offset, such as `Z`
- `determination`: `violation` or `no_violation`, for the case as a whole

```json
{
  "schema_version": 1,
  "case_id": "rvc_01Hq3Zt8KpWv5NcR2yLbXs7D",
  "submitted_at": "2026-11-25T16:02:10Z",
  "determination": "no_violation"
}
```

Just two other fields are allowed: `policy_categories`, which a `violation` determination needs, and the optional `verdicts`.